An events company has sketched a layout for its Claude ticketing assistant: one Google Cloud Storage bucket per continent and a workspace for every venue. The engineer plans to roll it out and watch the Claude Console for a warning if the numbers get too high.

No warning would come. For customer-owned storage in Enterprise Frontier Safeguards (EFS, in beta), which keeps a workspace's Sealed Safety Data in your own cloud account, Anthropic limits the number of buckets and the number of workspaces. Going over a limit means that data doesn't arrive in your bucket, and the Console shows no error.

Because this layout needs more than one bucket and many workspaces, the engineer should talk to the company's Anthropic account team first, before selecting a bucket in the Console or attaching one through the Admin API.